An engineer at a regional brewery can see the links between his ordering agent and the company's tool servers in the Claude Console, but he can't edit them. He considers scripting the change with an API key instead.

Those links are MCP tunnels, and neither route works for him as planned. In the Claude Console, managing tunnels requires the admin organization role. He holds the developer organization role, which lets him view tunnels there but not change them.

An API key isn't the credential for the scripted route either. MCP tunnels are managed with an access token that has the `workspace:manage_tunnels` scope, and that token is obtained through Workload Identity Federation.

He has two workable options: ask an organization admin to make the change in the Console, or have his automation obtain a `workspace:manage_tunnels` token through Workload Identity Federation. Each tunnel is created in a workspace.